To draw a day-by-day chart of each employee's Claude usage, Farid at a law firm has been sending one request per day and stamping the dates on by hand, because the time fields in his rows come back null.

The Claude API's Get Per-User Token Usage endpoint, a legacy Claude Enterprise report requiring a `read:analytics` key, fills a row's `starting_at` and `ending_at` only when the request sets `bucket_width` to `1d`, `1h` or `1m`. The request's `ending_at` then becomes required:

```bash
curl -G https://api.anthropic.com/v1/organizations/analytics/user_usage_report \
    -H "Authorization: Bearer $ANTHROPIC_API_KEY" \
    -d 'starting_at=2026-09-01T00:00:00Z' \
    -d 'ending_at=2026-09-08T00:00:00Z' \
    -d 'bucket_width=1d'
```

Each row then carries RFC 3339 timestamps for its UTC time bucket, with an inclusive start and exclusive end. One user may span several rows, and with `1m` the range may cover at most 24 hours. New integrations should use `GET /v1/organizations/analytics/usage`.